After trying `low` effort on Claude Sonnet 5.6, then prompting it to think less, an application might still respond too slowly. Only at that point does a model with thinking turned off become the right choice, and that model is Claude Sonnet 5.5. Projects already on it stay there with thinking off, while projects from other Sonnet or Haiku models switch to it. Note the syntax for Messages API code accustomed to `"disabled"`: Claude Sonnet 5.5 uses `thinking={"type": "between_tools"}` (Python) instead.